Kwame runs customer onboarding at a Zoom reseller. A new client has signed, and he wants his system to set the client up and then attach the names of the people who work there. The Account Management tag of the Zoom Commerce API, as listed in the partner-built Zoom plugin in the GitHub repository anthropics/knowledge-work-plugins, has two POST operations for this, both under the base URL `https://api.zoom.us/v2`:

```
POST /commerce/account
POST /commerce/account/{accountKey}/contacts
```

The first, operation ID `createAccount`, creates an end customer account. The second, `addAccountContact`, adds contacts to an existing end customer or to your own account, with the account identified by `{accountKey}` in the path. Both write paths use the singular `account`, whereas the tag's GET paths use `accounts`.